**What condition ends the wait on a batch?**

*Writing a CLI worker in PHP with the Claude SDK. It creates a Message Batch, then has to block until processing finishes. What do I call in the loop, and what do I compare against?*

Call `$client->messages->batches->retrieve($batch->id)` on each pass and leave the loop when `processingStatus === 'ended'`. That status is the signal to stop polling.

```php
while (true) {
    $current = $client->messages->batches->retrieve($batch->id);
    if ($current->processingStatus === 'ended') {
        break;
    }
    sleep($interval); // a delay you choose
}
```

Notice that the check reads the freshly retrieved object on every pass. Once the loop exits, move on to `$client->messages->batches->resultsStream($batch->id)`, where each entry's `result->type` reports whether that request `'succeeded'`, `'errored'`, was `'canceled'` or `'expired'`.